**Telling whether a shell-installed plugin still needs configuration**

Because a shell install of a Claude Code plugin asks no questions about `userConfig` options, some may be left without values. In that case `claude plugin install` can report how many are outstanding, and it adds `(M required)` directly after `not yet set` if required options are among those counted. The notice reads `N userConfig options not yet set — run /plugin configure <plugin>@<marketplace> in Claude Code, or pass --config KEY=VALUE.`